**Q: Why didn't prefix_diff.py report a content mismatch when my second request dropped the oldest thinking block and split one turn into two messages?**

Because the script ignores what the Claude API ignores in its preserved-thinking check, the validation that models such as Claude Fable 5.1 apply to replayed reasoning. Its content comparison skips the thinking blocks themselves. It also skips several smaller cases enumerated in the script's header, including a tool field left at its default value and a single turn split across several messages. Thinking blocks are still examined separately by the chain line: dropping the oldest is allowed, but removing a middle block or reordering prints `CHAIN-BREAK`.